Enterprise search is a Claude feature for users on Claude for Work, which means the Team and Enterprise plans. It adds a pre-configured project called "Ask Your Org" to the Claude sidebar. The project is built for unified knowledge access: from one place, a member can search the organization's knowledge sources, including Slack, Microsoft 365 and more. It comes with a guided flow for connecting work apps and with system prompts that Anthropic maintains for effective searches.